**Briefing: why a context layer matters more in open source**

*Subject.* Anthropic's article "Onboarding Claude Code like a new developer: Lessons from 17 years of development" covers Skyline, the open source protein analysis software that Brendan MacLean maintains at the University of Washington's MacCoss Lab. A context layer here means the recorded material, such as documentation and skills, that Claude draws on to understand a project.

*The argument.* The article holds that building and maintaining such a layer carries particular weight for open source projects, and it gives three reasons. These projects have no onboarding budget. They have no institutional memory beyond what gets written down. They also have no guarantee that any contributor will still be around next year.

*What context offers.* According to the article, context that has been built is available to every contributor. It also lasts across the lifetime of the project, which human institutional knowledge never does.

*The example.* Skyline's AI context is stored in its own repository, pwiz-ai, separate from the code. That repository is itself an open source artifact. The article calls it "context that belongs to the project, not any one contributor, and outlasts everyone who built it."

*Background on turnover.* Developers rotate often in an academic lab, since grad students finish degrees, postdocs move on and interns leave at the end of summer. By 2024, certain areas of Skyline's code had grown untouchable as developers turned over.

*A connection to Anthropic.* A footnote to the article records that Dario Amodei, co-founder of Anthropic, was previously a member of the MacCoss Lab.